Kwame leads a small open-source team and is adapting an automated URL check for his project. He wants the findings to show up where contributors already discuss their changes, and he is looking for an example of how to instruct Claude to deliver them there.

The link-review command in the anthropics/claude-cookbooks repository ends with such an instruction. The last line of `.claude/commands/link-review.md`, marked IMPORTANT, tells Claude to post its review as a comment on the pull request with this GitHub CLI command:

```
gh pr comment $PR_NUMBER --body "your review content"
```

Here `$PR_NUMBER` stands for the pull request's number, and the text after `--body` is the review itself. The file's frontmatter permits this step, since `Bash(gh pr comment:*)` is among its `allowed-tools`. Kwame can reuse both the closing instruction and that permission.